**Our users never type a prompt. Do the end-customer ZDR terms even apply to us?**

*Claude runs behind a fixed pipeline in our app. People press a button and get a result, and they have no way to steer the model.*

Settle that question before you start any setup. When the people who use your product can't direct or prompt the Claude model, your first step is to check whether you need the terms for offering zero data retention (ZDR) to your customers ("end customers").

The requirement to accept terms and check each end customer's eligibility is stated for promptable offerings. A product like yours may not fit that description, but that is something to check. Don't conclude on your own that the terms are unnecessary, and don't assume they're mandatory either.